Deciding what an autonomous agent consists of is separate from deciding where it runs. In Claude Managed Agents (beta), skills, MCP servers, tools, the system prompt and the model all belong to the agent. The configuration for where the work takes place belongs to the environment. When an instance of that agent is running inside that environment, working on one specific task and producing outputs, it is called a session.